"Has the company that makes this tool seen any change in its own output?" asks a skeptical staff engineer at a game studio, who is weighing whether to back a wider rollout of an AI coding assistant.

Anthropic gave a figure on January 29, 2026, when it announced contribution metrics for Claude Code. It reported that as Claude Code adoption increased internally, it saw a 67% increase in PRs merged per engineer per day. A PR, or pull request, is a proposed code change that gets merged into a repository. Anthropic said its engineering teams use Claude Code extensively and that contribution data helped it quantify the impact.

The 67% is Anthropic's own report about Anthropic's own engineers. To see what happens at the studio, the staff engineer can use Claude Code contribution metrics, which Anthropic built to help organizations measure this impact themselves.